Skills enabled for your claude.ai account form one of the skill locations that Claude Code recognizes. A skill is a set of instructions in a `SKILL.md` file that Claude can use. Account skills load in three kinds of session: Cowork sessions, cloud sessions, and Claude Code terminal sessions in which you have signed in with that same claude.ai account.